**Q: The RFQ has only written specs, no drawing. Am I right that Claude for Manufacturing's rfq-to-quote won't give me a firm quote from that?**

Correct. Text specs without a drawing put the line on path A of step 7, the design step of the rfq-to-quote skill. The estimating model is built from the text, every dimension is labelled `from_text`, and the result is a ROM (rough order of magnitude), never a firm quote. The customer document shows it as budgetary, with nothing about how it was estimated. The skill declines a request to send a path A line as a firm quote. A firm quote needs a drawing, and that drawing re-runs step 7.